A startup's engineering lead wants a customized plugin to reach her team's task tracker, code host, chat app and shared docs. She is curious which search words would be used to find connectors for each kind of tool.

The MCP reference in Anthropic's cowork-plugin-customizer skill (repository anthropics/knowledge-work-plugins) maps tool categories to keywords for `search_mcp_registry`, the tool that searches the MCP directory for connectors. Four categories cover her needs:

- `project-management`: `["asana", "jira", "linear", "monday", "tasks"]`
- `software-coding`: `["github", "gitlab", "bitbucket", "code"]`
- `chat`: `["slack", "teams", "discord"]`
- `documents`: `["google docs", "notion", "confluence"]`

The skill's workflow uses these mapped keywords when it isn't yet known which tool the user has. For her chat app, the search input would be:

```json
{ "keywords": ["slack", "teams", "discord"] }
```